**Q: People call the fan-out in the Claude orchestration mode example "idempotent". In practice, what do I get from that, and how do I turn it off for a clean run?**

You get cheap restarts. The Python example for the Claude API can spawn dozens of subagents, which is expensive to repeat, so it records each finished result in a journal, a local JSON file. Before dispatching a subagent it looks for a recorded result and returns that if one exists. When an interrupted run is started again, the only subtasks recomputed are those that never completed.

There is one limit: the journal deduplicates across runs, not inside a single fan-out wave, so don't count on it to merge duplicates queued together. For a clean run, delete the journal file.